A law firm's IT developer watches the Owner archive the compromised Claude Enterprise MCP tunnel that served the firm's document search. The tunnel is now archived, and he ticks "tokens dead" off his incident checklist.

That tick is premature, because archiving a tunnel leaves its tokens unrevoked. The Owner revokes them in a separate step:

1. On the **Tunnels** page in **Organization settings**, set **Status** to **All**.
2. Open the archived tunnel.
3. Revoke every token listed under **Setup tokens** and under **Connect tokens**.

When a revoke fails, the Owner tells the engineer who runs the tunnel stack. One kind of tunnel is exempt: if its banner said "This is a beta tunnel," the revoke step is skipped. The firm's tunnel carried no such banner, so both token lists have to be worked through.